`subagents` set to `{"type": "disabled"}` keeps delegation off when a Claude Managed Agents (beta) agent that has an advisor model and no subagents moves from `coordinator` to `multiagent_20261001`. Disabling `subagents.inline_agents`, the setting that lets the agent define subagents itself, while listing no agents makes the request fail with a 400 error.

```json
{
  "multiagent": {
    "type": "multiagent_20261001",
    "subagents": { "type": "disabled" },
    "advisor": { "type": "enabled", "model": "claude-opus-5-6" }
  }
}
```